**`agent` and `environment_id` in `anthropic_beta_deployments`**

`agent` is a read-only attribute on each deployment listed by the `anthropic_beta_deployments` data source in the Anthropic Terraform provider. It references the agent that the Claude Managed Agents deployment runs, resolved to a concrete version, and contains `id` (String) and `version` (Number). The neighboring `environment_id` attribute holds the ID of the environment where the deployment's sessions run.

```hcl
data "anthropic_beta_deployments" "all" {}

output "agents" {
  value = data.anthropic_beta_deployments.all.items[*].agent
}
```